**Why sub-agents may sit idle after a prompt override**

An agent in anthropics/agent-sdk-workshop, the Python workshop for the Claude Agent SDK, has to receive an instruction to hand work to its sub-agents (helper agents). If delegation is not happening after you replaced the way the system prompt is assembled, that instruction might be missing. Normally no one writes it by hand: the text "you can delegate to these sub-agents" is appended automatically as a suffix by the workshop's shared runner.